A backend developer knows exactly how he would investigate a recurring bug by hand, but his AI agent wanders elsewhere. In Office Hours with Boris Cherny, creator of Claude Code, Ramp CTO Rahul Sengottuvelu explained how Ramp handles this. The starting point is the "correct trace," the sequence of what the agent must do: for example, first query one source, then query other sources and read the code in certain repos.

Once that sequence is clear in a person's head, Sengottuvelu said, the agent's trace can be shaped "purely through prompts and tools and skills." He added an argument for cases that still fall short. Because model capabilities are, in his words, on an exponential increase, a team whose workflow is not working right now should trust that it will get there: "just ship it and wait." The developer would write down his own sequence first.